**Q: Surely Amazon Q in Connect brought average handle time down everywhere it was tried?**

It did not. Jack Hutton, a product manager for Amazon Q in Connect, described an exception in Anthropic's case study: "For one customer pilot, their average handle time actually increased. But this is because agents who normally would just transfer away hard contacts could now solve them." In that pilot of the Claude-powered assistant from Amazon Connect, the longer handle time came from agents keeping and resolving difficult contacts that they would previously have passed along. Hutton's remark covers one customer pilot. The same case study separately says that businesses like Orbit have reported 10-15% time savings on every customer contact through AI-assisted support.